**What happens to an MCP event that keeps failing**

An event that an endpoint never accepts is not resent forever. After a limited run, such as 3 to 5 attempts within 10 to 15 minutes at most, the MCP server gives up, and the event counts as abandoned when the server computes the resume cursor. It can still be recovered through cursor replay, provided the upstream system is durable. The clock stops while delivery is suspended. These caps on attempt count and retry window are SHOULD-level recommendations in the MCP Events Extension, SEP-3415, created 2026-10-05.